Concomitant Therapy is Section 6.6 (target 50 lines) of the protocols drafted by the clinical-trial-protocol skill in Anthropic's anthropics/healthcare repository. It deals with medications taken alongside the study intervention. The allowed medications listed by the skill are standard of care for the underlying disease, supportive care, medications for comorbidities, and rescue therapies for breakthrough symptoms. Over-the-counter medications are generally permitted unless contraindicated. Vitamins and supplements are also generally permitted, with the condition that they are documented.